**Q: Need a ballpark for a cost estimate: what has Haiku 5.5 cost per success on Claude Managed Agents?**

About $0.011 USD per passed attempt in Anthropic's measurement. On a Claude Managed Agents task set of 79 tasks, Claude Haiku 5.5 at `medium` effort passed 93% of attempts.

Two limits apply before that number goes into an estimate. It comes from a single run, and it reflects Anthropic's task set, which may be easier or harder than yours. Haiku 5.5 suits high-volume and latency-sensitive work with checkable outputs. For your own figure, run your real tasks, include the tokens spent on failed attempts, and look closely at the hardest tenth of the workload.